**Checklist for bring-your-own-storage with Enterprise Frontier Safeguards?**

*I assumed the job ends once my customer's storage bucket is registered on Claude Platform. A teammate disagrees. What else gets configured?*

Registering the bucket is one of three parts. A customer-held setup for Enterprise Frontier Safeguards (EFS) covers the customer's own bucket, the customer's own key, and a linked workspace, which is a workspace tied to one customer's user profile.

Order matters when the customer uses a key: don't send any request through the workspace, test requests included, before that key is attached. Also check whether an existing linked workspace is on Legacy zero data retention (Legacy ZDR). EFS can't be enabled there, so create a new linked workspace and move the customer's traffic over.